A school-timetabling startup has created its scheduling agent on a server that it runs itself. The call that starts a run asks for a second identifier, and the developer never knowingly created anything else.

A session on a self-hosted Claude Managed Agents server takes two IDs: the agent's (`agent_...`) and the environment's (`env_...`). The environment is what a worker serves when it runs the agent's built-in tools. Where to find it depends on the setup:

| Setup | Environment |
| --- | --- |
| Quickstart stack | Created with the name `compose-sandbox` |
| Helm charts | Created with the name `default` |
| Your own workers | The ID that the admin CLI printed |

To turn a name into an ID, list the environments, then export both IDs, replacing these examples:

```bash
ant beta:environments list
export AGENT_ID=agent_011CYm1BLqPXpQRk5khsSXrs
export ENVIRONMENT_ID=env_01595EKxaaTTGwwY3kyXdtbs
```